# Targeting one kind of subagent with a hook

Limiting a Claude Code hook to a single kind of subagent means knowing which string identifies it. For your own custom subagent, look at the frontmatter and use the value of `name`; the file's name plays no part. For agents built into Claude Code, use names like `Plan`, `Explore`, or `general-purpose`. This string is the agent type, and it is what matchers on `SubagentStart` and `SubagentStop` compare against. Plugin-shipped subagents differ, since their type is plugin-scoped, as in `my-plugin:reviewer`.